This cURL call to `GET /v1/compliance/apps/sessions/local` lists Claude Enterprise local sessions (those on users' machines) created since July 1, 2026, up to 100 in the response. The Compliance Access Key, which needs the `read:compliance_user_data` scope, goes in `x-api-key`, and `-G` with `--data-urlencode` places the filters in the query string.

```bash
curl --fail-with-body -sS -G \
  "https://api.anthropic.com/v1/compliance/apps/sessions/local" \
  -H "x-api-key: $ANTHROPIC_COMPLIANCE_ACCESS_KEY" \
  -H "anthropic-version: 2026-10-21" \
  --data-urlencode "created_at.gte=2026-07-01T00:00:00Z" \
  --data-urlencode "limit=100"
```